**When the remote host controls the network route**

The remote machine's own network route, plus whatever Claude Code managed settings exist on that machine, determines how the agent connects in one type of Claude Desktop on 3P session. Nothing about proxies carries over from the local device: `egressProxyUrl` and `egressProxyPacUrl`, the OS proxy configuration, and proxy variables in the device's Claude Code managed settings are all left behind. This is the behavior of the Claude Code engine in an SSH remote Code session.